# Decision guide: where to adjust how a Claude project behaves

A project in Claude Code is an ongoing conversation in which Claude starts a thread for each task and runs the threads in parallel. Projects are in public beta on Pro, Max, Ultra, Team, and Enterprise plans. Different adjustments belong in different places, so match your goal to a row.

| What you want | Where to do it |
| :- | :- |
| Check or set the model and effort that new threads use | The **Threads** setting in **Project settings > General**, ideally before the first batch of work |
| Have threads open pull requests only when you ask | The task itself or the project instructions |
| Start threads from a branch other than the repository's default branch | The task itself or the project instructions |
| Fix a message that Claude routed the wrong way | Tell Claude in the conversation |
| Keep a new project to a cautious pace | Ask Claude in the conversation |

**Task or instructions?** Project instructions are the brief that every new thread starts from, so a pull request or branch rule written there reaches all new threads. You can also state the rule in the task you send.

**Routing corrections.** Say what you wanted, for example "reuse the existing thread for follow-ups" or "answer here instead of starting a thread."

**Pacing.** While a project is new, ask Claude to propose threads before it starts them and to run only a few at a time. These limits are meant to be temporary: remove them once a few threads have come back as you wanted.